**Q: Picking between Claude Haiku 4.5 and Claude Haiku 5.5 on Microsoft Foundry for very long transcripts. Same context size?**

No, they differ by a factor of five. On Microsoft Foundry, Claude Haiku 4.5 has a 200k-token context window, while Claude Haiku 5.5 has a 1M-token context window.

The general rule is short: every Claude model available on Foundry has the 1M-token window, with two exceptions that have 200k tokens. Those are Claude Haiku 4.5 and Claude Opus 4.5, the latter of which is deprecated. If your transcripts need more than 200k tokens of context, choose Haiku 5.5 (default deployment name `claude-haiku-5-5`) or another available model outside those two exceptions.